**Product wants a funnel chart splitting "abandoned approval" from "link timed out" in our Claude linked billing flow. Which signal separates them?**

None does. In Claude Platform OAuth linked billing (beta), three situations end with no callback to your app: the person closed the approval page, the `request_uri` had passed its 10-minute lifetime, or the single-use `request_uri` had already been used. From your side all three look the same, so the chart can only have one "no callback" bucket for them.

The recovery is identical too. When someone returns to your product and you never got a callback, create a new pushed authorization request and send them to approve again.